For HIPAA questions about Claude on Amazon Bedrock, consult that platform's own compliance documentation. The same holds for Claude Models on Google Cloud in its Google managed form. The cloud provider, not Anthropic, processes the data on these two services. They are partner-operated platforms, a category that Anthropic's HIPAA readiness arrangement for protected health information (PHI) does not cover.